If a response on Claude Models on Google Cloud (Google managed) stops at `max_tokens` and comes without a resumption token, check how the request was submitted. Resumable Messages is available in beta on this platform, but one submission route is excluded both ways. Requests sent along it never receive a token, and they can't include one to pick up an earlier turn either. That route is the Google Cloud batch prediction job.